Collaboration agreements in which each party contributes and receives rights, and reseller agreements with flow-through IP, can leave it unclear whether a company is giving or getting IP. In such cases Claude is directed to put the question to the user: granting, receiving or both. An answer of both leads to a separate review for each direction. This handling of an ambiguous side is written into ip-clause-review, a skill of the ip-legal plugin in anthropics/claude-for-legal.